Someone with no push rights can open a pull request from a fork, and that person could steer an AI security scan into running the fork's code and spending the repository's model credential. To guard against this, pull requests whose branch lives in a different repository fail the job unless configured otherwise. That is the default behavior of the Claude Security plugin for Claude Code when it runs as a GitHub action.